**Spend categories for Claude in Slack**

Claude in Slack, known as Claude Tag, has five spend categories: `scheduled`, `proactive`, `monitoring`, `engaged` and `dm`. A Claude API cost report can be restricted to one or more of them, and doing so excludes any usage that carries no category. On the beta Get Cost By Dimension endpoint, `GET /v1/organizations/analytics/cost`, the category names are passed through the `claude_tag_categories[]` filter.